`meeting.participant_joined` and `meeting.participant_left` are two Zoom webhook events about the people in a meeting. According to the webhooks reference of the Zoom plugin, a partner-built Claude plugin in anthropics/knowledge-work-plugins, Zoom sends the first when a participant joins a meeting and the second when a participant leaves. Both appear in the reference's table of meeting events.